A matter's `history.md` file gains one new line when Claude runs a trademark, copyright, patent or trade secret infringement triage while that matter is active. The entry is appended to the file, and it is limited to a single line. This step comes from the `/infringement-triage` skill, which belongs to the ip-legal (IP Counsel) plugin in Anthropic's claude-for-legal repository.